**We use Claude Platform on AWS. How do I point the `ant` CLI at it, and how does it authenticate?**

You need `ant` 1.42.0 or later, and `ant apply` (which syncs agent and environment files from your repo) requires a newer version than that. Provide a region and a workspace ID, either as the environment variables `AWS_REGION` and `ANTHROPIC_AWS_WORKSPACE_ID` or as the flags `--aws-region` and `--aws-workspace-id`:

```sh
export AWS_REGION="<region>"
export ANTHROPIC_AWS_WORKSPACE_ID="<workspace-id>"
ant auth status
```

Commands, `ant apply` among them, are then sent to the AWS gateway (`ant beta:worker` doesn't read these settings). Requests carry SigV4 signatures, the AWS request-signing scheme, made with whatever the AWS default credential chain turns up: `AWS_PROFILE`, SSO, environment keys or a role.